HIPAA readiness, Anthropic's arrangement for processing protected health information (PHI), covers the Claude API (`api.anthropic.com`) for eligible features listed in the feature eligibility table. On Claude Platform on AWS and on Claude Models on Google Cloud (Anthropic managed), it applies to the eligible features that each platform supports. Claude in Microsoft Foundry is an eligible service when you meet the HIPAA readiness requirements for Microsoft Foundry.